An obscurely worded case counts as a defect in an audit of an eval for a Claude API application, even when low scores make it look usefully demanding. On such a case, the score tracks how well the model deciphers the prompt, which is not the ability that the case was written to test. The auditor's recommendation is a rewrite: describe the problem in plain terms, and let the challenge come from the problem itself.